**Avoiding repeated explanations of design taste**

Describing the same formatting rules, aesthetic direction and quality bar for each new piece of work is repetitive. Those preferences can be bundled once, together with visual references and examples that turned out well, so that Claude follows them consistently as a reusable workflow. The package is called a Skill, and Claude itself can help build one when the user asks for a content design skill.